**`anthropic_beta_tunnel` and the tunnel's token**

The `anthropic_beta_tunnel` data source in the Anthropic Terraform provider describes an MCP tunnel, which lets Anthropic reach MCP servers inside a private network, but it does not expose the tunnel's token. Because the token is not one of its attributes, Terraform does not store it. Anyone who needs the token has to get it from the Console or the API.